**A home-added tool stops working in Chat**

Kenji, a product manager, had added a small local tool server to Claude Desktop so that Claude could read his task tracker. His company's rules blocked it in Code, so he used it in Chat and Cowork. After an update it stopped there as well, and a notice appeared.

The tool was a local MCP server added under Settings > Developer. Claude Code has two managed lists for such servers, `allowedMcpServers` and `deniedMcpServers`. Claude Desktop v6.6395.0 (2026-11-17) made those lists apply to these local servers in Chat and Cowork too, not only in Code. A server that the lists refuse stops after the update, and a notice says so.

Switching to another part of the app no longer gets around the refusal. Kenji's route is to ask the administrator who maintains the two lists to review his server.